Reaching every student where they are is the problem in a class of 200 and in a class of 15, according to Syracuse University's Jeff Rubin. He argued that teachers lecturing, students taking notes and an assessment at the end is a model unchanged for more than a hundred years, and that it cannot be individualized. AI, he predicted, will allow that. This is why Rubin named a fundamental change in pedagogy as his largest goal for Claude at Syracuse.